**Sending a string that really starts with `@` through `ant`**

Some values begin with an at-sign without being paths; a handle such as `@handle` is one example. Anthropic's `ant` CLI would try to load a file for such a string when it appears in a body on stdin or in a structured (YAML or JSON) flag value, because a leading `@` marks a file reference there. To have the text sent literally, prefix it with a backslash and leave it unquoted or use single quotes. The escape sequence is `\@`.